**Q: We really do need this host allowed, but the Claude Tag API keeps refusing the domain entry with `credential_host_restricted`. Can I lift the block with another API call?**

Not through the API. On a domain entry request, this `400` error means that the host is blocked by an entry that the Claude Tag API (beta, Claude Enterprise organizations only) can't change, such as a read-only entry. Since you need the host, open claude.ai and change the block entry there. If claude.ai doesn't list that entry, ask your Anthropic account team.

The other fix is to drop the blocked host from the request, which is the simpler choice whenever a team can do without that host.